A technical project manager fears that a data migration could delay a release, and he needs the director to act rather than nod. The stakeholder-update skill in Anthropic's product-management plugin lays out five steps for communicating a risk, each with a sentence pattern:

1. State the risk clearly: "There is a risk that [thing] happens because [reason]"
2. Quantify the impact: "If this happens, the consequence is [impact]"
3. State the likelihood: "This is [likely/possible/unlikely] because [evidence]"
4. Present the mitigation: "We are managing this by [actions]"
5. Make the ask: "We need [specific help] to further reduce this risk"

Filled in for the migration, the five sentences tell the director the cause, the cost, the odds with supporting evidence, the actions already underway and the specific help being requested.